# Launch review: why nobody could sign in to our agents console on Monday

**Background.** We run self-hosted Claude Managed Agents, and our server offers a browser console at the same address as its API, `https://cma.example.com`. Console sign-in is a job that an administrator does once. It has three parts: single sign-on including the terminal login, HTTPS, and registering the console's address with the identity provider. We announced the console before anyone had opened it and signed in, which is the way to check the setup.

**Finding 1: plain HTTP.** The announcement linked to an `http://` address on an internal hostname. Sign-in over plain HTTP works only at `localhost` or `127.0.0.1`, so it could not work from colleagues' laptops. We placed a TLS-terminating proxy in front of port 8400 and shared the HTTPS address.

**Finding 2: audience order.** The console has no identity provider application of its own. It uses the application registered so that developers can log in from a terminal. Our issuer entry listed several values under `audiences`, and that application's audience was second. The console compares each token with the first entry only, so we moved the audience to the top.

**Finding 3: missing address registration.** The terminal-login application knew nothing about the console. We added `https://cma.example.com/`, with the trailing slash, as its second redirect URI. We also allowed the origin `https://cma.example.com`, written without the slash, for cross-origin (CORS) requests.

**Verification.** An administrator opened `https://cma.example.com/`, clicked **Continue with SSO**, and got in through the identity provider.

**Action item.** On any future server, finish all three parts and perform one real sign-in before announcing. A server with no sign-in configured shows a console message saying that logging in isn't set up on this server, and that message should go to an administrator.